**Timeline: From Data Science to AI Consulting at Quantium**

This sequence follows the account that Justin Spratt, Executive, AI Partnerships at the Australian AI and data analytics company Quantium, gave Anthropic in a Q&A.

**The two decades before.** Quantium built data assets for banks, governments, retailers and health organizations.

**When AI became a real category.** Spratt said the earlier work had left Quantium with the data foundation, customer relationships and operational track record it needed. Many of its AI conversations concerned acting on data that Quantium had itself architected, built or managed.

**Coming out of 2025.** Anthropic's question noted that many enterprises were worried about AI investments already made. Spratt described anxiety among C-level executives about pilots that had produced no value.

**At the time of the Q&A: training.** Quantium was running AI Executive Edge, a peer-to-peer masterclass in generative AI for the C-suite. Its leadership team delivered three hours of practical, in-person training to other CEOs and executives, and the program had been extended to clients' leadership teams so that they could use generative AI in their own roles. Part of the teaching material was a digital twin and a digital advisory board that CEO Adam Driussi had spent significant time building for himself.

**At the time of the Q&A: growth.** Alongside retail and financial services, Spratt counted mining as a meaningful growth area, citing the checklist-heavy, investment-rich operational safety work at remote sites. Hiring was the bottleneck, with roughly 100 new AI-skilled people joining a 1,200+ person organization simply to keep up.

**The next two to three years.** Spratt said demand for agents over this period appeared to be exponential.